ViBench is a public vibe-coding benchmark from the team of Michele Catasta, President & Head of AI at Replit. What it scores is whether the generated app works. Catasta presented it at Anthropic's Code with Claude event in San Francisco, in a session on evaluating Replit Agent, as the way his team closed the gap between evals (evaluations) and a model's actual performance in production.